A warehouse restocking assistant asks a manager to approve two purchase orders. The manager approves one, an error flashes by, and the agent goes back to waiting. The developer wonders whether to throw away the pending work and start over.

There is no need. In Claude Managed Agents (beta) with async tools, the agent's tool calls run inside scripts, and a thread that needs an answer from the client goes idle with `requires_action`. An `exhausted` error, meaning a `session.error` whose `retry_status` has the type `exhausted`, can come from outside a model request just as the server starts to run the thread again. If the thread was at `requires_action` and a call still waits on the client, the idle event has `requires_action` again and the scripts stay open. The app should keep the second purchase order on the manager's screen and send its answer when the manager decides.